A title-only slide can be added to a deck in `python-pptx` with `prs.slides.add_slide(prs.slide_layouts[5])`, and its heading is set through `slide.shapes.title.text`. The `prs` object comes from `Presentation("./templates/firm-template.pptx")` when a template is provided, and from `Presentation()` when none is:

```python
from pptx import Presentation
from pptx.util import Inches, Pt

prs = Presentation()

slide = prs.slides.add_slide(prs.slide_layouts[5])    # title-only
slide.shapes.title.text = "Valuation Summary"

prs.save("./out/pitch-<target>.pptx")
```

The closing `prs.save(...)` call writes to a path under `./out/`. This is the pattern given by the `pptx-author` skill in Anthropic's financial-services repository.